# Self-check: true or false on EFS customer-owned storage

These statements concern Enterprise Frontier Safeguards (EFS, beta) and its customer-owned storage, which keeps a workspace's Sealed Safety Data in your own Amazon S3 bucket, connected through the Claude Console.

**"A deleted organization can't trigger the 'Another organization's External Storage' check."** False. This **Test setup** check can count a deleted organization's storage destinations. It fails when another Anthropic organization has used part of the setup, or when a different AWS account is using the bucket name.

**"That failure means abandoning the AWS account."** False. You can keep an account that another organization used. Confirm that you deployed the dialog's file for this bucket and retest. If the failure remains, or the account was never used by another organization, restart at **Connect storage** with a new bucket name and a dedicated key and roles. A repeat failure goes to your Anthropic account team.

**"Running the setup file lets a bucket with roles like `anthropic-efs-ingest` receive Transcripts and Safety Cases."** False. Fixed-name roles rule that out, retries don't help, and the setup file must not be used to update that bucket. Change to a new bucket and select it under both **Sealed Safety Data storage** and **Safety Case and Transcript storage** before saving. On Claude Platform on AWS, ask the account team first.

**"An Ineligible label on the Enterprise Frontier Safeguards card can come from your own organization's policy."** True. It might appear when the policy requires Anthropic Human Review, and an admin must change that policy. If a Human Review save error stems from missing approval, an Organization Admin accepts the terms, and you ask the account team if none are offered. Otherwise, reload, save again, and escalate if the error returns.